`Anthropic::StopReason::TOOL_USE` and the `Anthropic::Models::AnthropicBeta::*` constants are examples of how the Anthropic SDK for Ruby represents API enums. Sorbet, the Ruby type checker, has no literal types, so each enum is a branded `Symbol` alias with constants. In a Sorbet-checked file, such as the repository's typed examples, comparing with a bare symbol is an error because Sorbet sees an always-false comparison. Compare against the constant instead:

```ruby
message.stop_reason == :tool_use                        # error under Sorbet
message.stop_reason == Anthropic::StopReason::TOOL_USE  # compare with the constant
```